**A logging-only script stopped the cleanup**

A student wants a record of every discarded working copy in his Claude Code sessions. His worktrees come from a `WorktreeCreate` hook, so he adds a script that appends a line to a log when one is removed. From then on the directories are never deleted.

His script is a `WorktreeRemove` hook, and once that hook exists Claude Code doesn't fall back to git. The outcomes are:

- **Exit 0, directory still there:** he must remove it himself.
- **Non-zero exit, directory at `worktree_path` still exists:** the removal fails and the worktree stays on disk.
- **Non-zero exit after deleting the directory:** it counts as removed.

His logger exits 0 and deletes nothing, which is the first case. The fix is to make the hook delete the directory too, after checking for uncommitted work and for a disk mounted inside.